**Any advice on getting good use out of `/standup` in the Engineering plugin?**

The skill, found in Anthropic's `knowledge-work-plugins` repository, offers three tips of its own. First, run it every morning, so that it becomes a habit and you "never scramble for standup notes". Second, once Claude has generated the update, add any nuance about blockers or priorities yourself. Third, ask for the format that suits where you'll share it: the skill suggests having Claude format the update for Slack, for email or for your team's standup tool.